**I added `credentials_encryption_key` under `store:` in the settings file, and now my self-hosted Claude Managed Agents server won't boot. Typo?**

Spelling isn't the issue: that setting is environment only, and the server doesn't start if it appears in the file. Remove it and supply `CMA_STORE__CREDENTIALS_ENCRYPTION_KEY` instead. The value is 32 random bytes in base64, and it encrypts the credentials stored in PostgreSQL. The Docker Compose and Kubernetes installs already set it, so check before replacing it: losing or overwriting your only copy loses the credentials it encrypted.

Its companion, `CMA_STORE__CREDENTIALS_ENCRYPTION_KEYS_RETIRING`, is environment only too. It holds earlier keys that the server can still decrypt with during a key rotation, and it needs the current key to be set. Both apply only with `store.backend: postgres`.